Where does an Agent Skill actually run when a Claude Messages API request uses one? The folder of instructions, scripts, and resources runs in a code execution environment, and a request gets that environment from the code execution tool. Two things follow for the developer. The `tools` array needs an entry such as `{"type": "code_execution_20250825", "name": "code_execution"}` alongside the `container` parameter that lists the Skills. The model named in the request must also be among those in that tool's API support section.